**Smallest possible OpenTelemetry setup for the Anthropic .NET client?**

*I'm on my first week with Claude in C#. I only want spans printed in my terminal so I can tell tracing works. What do I write?*

Build an OpenTelemetry tracer provider, which is the object that collects spans and hands them to an exporter. Subscribe it to the Anthropic C# SDK's source name, `com.anthropic.sdk.csharp*`, and attach the console exporter:

```csharp
using Anthropic;
using OpenTelemetry;
using OpenTelemetry.Trace;

using var tracerProvider = Sdk.CreateTracerProviderBuilder()
    .AddSource("com.anthropic.sdk.csharp*")
    .AddConsoleExporter()
    .Build();

AnthropicClient client = new();
```

The `AddSource` call makes the provider receive the SDK's spans, and the string includes the trailing `*`. `AddConsoleExporter()` prints each span to the console. Register the provider before the first call that you want traced.